Claude Mythos 5 is the one model that separates Amazon Bedrock (bedrock-runtime) from the Claude API in Messages API classifier refusals, which are responses to requests that a safety check has declined. The bedrock-runtime list holds every model on the Claude API's list except this one. Claude Mythos 5 does appear on Amazon Bedrock, Claude Models on Google Cloud and Microsoft Foundry (hosted on Anthropic). It is not listed on Claude Platform on AWS or on Microsoft Foundry (hosted on Azure).